**Q: Is there a SandboxAQ integration for Claude, and where would I find it?**

Yes. SandboxAQ is listed as a plugin in the Claude marketplace, at claude.com/marketplace/plugins/sandboxaq, and the listing page has an "Add to Claude" link. Its tagline reads "Large Quantitative Models for scientific discovery." Large Quantitative Models, abbreviated LQMs, is SandboxAQ's name for its models that combine physics-based simulation with machine learning. The listing names drug discovery and materials innovation as the areas these models are meant to accelerate, and it presents the plugin as a way for researchers to reach them in natural language.